**Q: Writing a schema for Claude Rate Limits API entries. Which fields describe one entry, and what shape is the limit data?**

Each entry stands for one rate limit group. The `group` object is on every entry and always has `type` plus `id`, an opaque identifier prefixed `rlg_`. The `models` field lists model IDs and aliases for model groups and is `null` otherwise. The `limits` field is a list of `{type, value}` pairs, where `type` names the limiter and `value` is the configured limit:

```json
"limits": [
  { "type": "requests_per_minute", "value": 4000 },
  { "type": "input_tokens_per_minute", "value": 10000000 },
  { "type": "output_tokens_per_minute", "value": 800000 }
]
```

Those values are examples. The three limiter types aren't the full set; a `batch` group, for instance, uses `enqueued_batch_requests`.